A paramedic agreed in October 2026 to let her research interview with Claude be made public. That night she worried that readers would find her Claude account details attached to the transcript.

Her session ran on Anthropic Interviewer, Anthropic's research survey tool on consumer products such as Claude Free, Pro and Max. For sessions completed on or after September 29, 2026, Anthropic de-links an interview from the participant's Claude account information before it shares or publishes that interview externally. The de-linking comes first, and it applies whether the interview is shared with outside parties or published. Her transcript would therefore be separated from her account information before release. Publishing an interview still carries risks, which Anthropic covers in a blog post about these choices.